**Designing history compaction from scratch for Claude Haiku 5.5, no betas. What shape should it take?**

Use simple compaction and run it synchronously. That is the recommended shape under preserved thinking, the Claude API check that ties each `thinking` block to the exact conversation before it, when you aren't using the `compact-2026-09-04` on-demand compaction beta.

Tail-kept compaction and background compaction (a second request writes the summary while the session carries on) have no append-only client-side form without that beta. If you use either anyway, you have two options: send `drop_block` from the swap onward, so mismatched thinking is dropped instead of failing the request, or strip the thinking from the turns you keep. Treat `drop_block` as a stopgap. Dropped blocks aren't billed, but the lost reasoning gets re-created, which can increase output tokens.